A new hire at a coffee-subscription company opens her first agent alert and is surprised to see two teammates' addresses on it. She assumed each person got a separate message about only their own agents, and she asks whether something is misconfigured.

Nothing is. On a self-hosted Claude Managed Agents server, risk detection sends every email to all the addresses in the `recipients` list of the `mail` settings, and each recipient sees the others. That covers messages about paused agents as well as those about new high-risk sessions found by a daily check.

```yaml
mail:
  recipients:
    - alerts@example.com
    - user@example.com
```

With this list, both addresses receive every alert and each sees the other. Entries are plain addresses with no display name. A working `mail` section also needs `host` and `from`.